Ten calls? Twenty? The developer of an auction-house cataloguing agent on the Claude API is guessing at a ceiling for how long the agent may research each lot.

Recorded tasks remove the guesswork. The procedure is the same for a token, call or time limit:

1. Take a candidate value and count how many recorded tasks it would have ended.
2. Among those, count how many were answered right. Those are correct catalogue entries the limit would have thrown away.
3. Place the limit above what healthy tasks need.
4. Check the eval with the limit in place.

The last step matters for two reasons. A limit the model can see (a signal) adds pressure to finish, which can cost quality. A limit enforced by the code or the API (a stop) costs an answer whenever it fires.